**Q: I assumed our Priority Tier commitment would follow us to whichever Sonnet model we upgrade to. We're leaving Claude Sonnet 4.5 next quarter. Correct?**

Not if the destination is Claude Sonnet 5.6, which doesn't support Priority Tier. Holding a commitment doesn't change that, so requests to `claude-sonnet-5-6` can't rely on it.

Plan your Claude Sonnet 5.6 capacity without Priority Tier, and do that planning before the move. Nothing may fail to alert you, since this is one of the changes that can affect an application even when every request succeeds. Teams migrating from Claude Sonnet 4.6, Claude Sonnet 4 or Claude Haiku 4.5 face the same change.